**Timeline: Claude Security through the end of 2026**

**April.** Claude Security, Anthropic's product for finding vulnerabilities in code, entered public beta.

**April to October 21, 2026.** By Anthropic's account, thousands of organizations used the product to find over a million vulnerabilities. Anthropic also reported what teams had asked for: coverage that stays current without anyone having to schedule it. A scan captures one moment, while code changes every day.

**October 21, 2026.** Anthropic announced a new version and made it available that day in public beta for Claude Enterprise customers. The version monitors repositories continuously: Claude first runs a deep baseline scan, then regularly scans changes according to their risk and complexity, which keeps the list of reported issues close to the current state of the code. The release also tracks those findings until they are fixed, learns from context that a team supplies, and connects to other tools through an API and MCP.

**Through December 31, 2026.** A credit offer came with the October release. Under it, organizations receive free usage credits of $25,000 each month for two months. December 31, 2026 is the last day of usage that the offer covers, and Anthropic directed customers to the Help Center for the full terms.